**Parallel tool use doesn't require every call to be the same kind**

Parallel tool use means that Claude calls several tools within one Messages API response. The calls needn't be uniform: some can be async while the others aren't. An async call is one whose slow work the application runs in the background, answering first with a running result and sending the final output later as a late result. The other calls get their answers right away. Mixing the two requires a model that supports async tools, and a loop that calls the API itself, since the SDK's tool runner has no async tool support.